`{}` is the value of `tags` on a Claude Compliance API local session (a Claude Enterprise session on a user's machine) in several cases. The session's latest Claude API call may have carried no tags or been made in a claude.ai project. The organization may be ineligible for tags, or it may use a customer-managed encryption key. These are examples rather than a full list, so an empty object has more than one possible cause.